**Troubleshooting: a workspace role on Claude Platform cannot be assigned, changed or removed**

Claude Platform has organization roles (admin, billing, developer, user) and workspace roles, which apply inside a single workspace. Most blocked changes come from the way the first set controls the second.

**"I can't give a developer Workspace Billing."**
That role cannot be assigned manually. A person inherits it by holding the organization `billing` role. Organization users and developers can receive Workspace Admin, Workspace Developer, Workspace Limited Developer or Workspace User.

**"An admin has access to a workspace that nobody added her to."**
This is expected. Organization admins hold Workspace Admin in all workspaces automatically, just as billing members automatically hold Workspace Billing. A promotion to admin or billing brings automatic access to every workspace.

**"I can't remove a billing member from a workspace or change his role there."**
While he holds the organization billing role, he stays in the workspaces and his workspace role is locked. You may upgrade him to Workspace Admin, and that is the only exception. For any other change, alter his organization role first. Organization admins are locked in the same way and have no exception.

**"A former admin lost most of her workspaces but kept two."**
A demotion from admin or billing to user or developer removes access to all workspaces other than those where the person had a manually assigned role. The two she kept are ones where someone assigned her a role by hand.

**"A new developer has no access to the workspace we created for his team."**
Organization users and developers are added manually, one workspace at a time. Add him and choose one of the four assignable roles.